**Internal brief for the sales engineering team: agent access to our MCP server**

Customers have begun asking whether their Claude Managed Agents agents can call our MCP server under the agent's own identity. The mechanism is the workload authorization grant. Anthropic sends the grant to our token endpoint, our OAuth authorization server verifies it, and we reply with an access token for the MCP server. The configuration of that authorization server falls on us as the MCP server's operator.

**Status to quote.** The feature is in beta on the Claude API under the `managed-agents-2026-04-01` beta header. Access for testing a server is by request at https://claude.com/form/workload-authorization-grants.

**Data retention.** It is not eligible for zero data retention (ZDR), with one exception: self-hosted Managed Agents under Legacy ZDR. Sessions are stateful resources, and transcripts persist until they are deleted.

**Supported models.**

- Fable: `claude-fable-5-2`, `claude-fable-5-1`, `claude-fable-5`
- Mythos: `claude-mythos-5-2`, `claude-mythos-5-1`, `claude-mythos-5`, `claude-mythos-preview`
- Opus: `claude-opus-5-6`, `claude-opus-5-5`, `claude-opus-5`, `claude-opus-4-8`, `claude-opus-4-7`, `claude-opus-4-6`, `claude-opus-4-5-20251101`
- Sonnet: `claude-sonnet-5-6`, `claude-sonnet-5-5`, `claude-sonnet-5`, `claude-sonnet-4-6`
- Haiku: `claude-haiku-5-5`, `claude-haiku-4-5-20251001`

**A distinction to raise early.** Ask which product the customer means. Claude Tag also presents tokens to authorization servers, but they use another format and do not pass the checks written for Managed Agents grants. A verifier built for Managed Agents will turn them away, so do not promise Claude Tag access on the strength of this work. Claude Tag has its own setup for connecting an authorization server.